**What's inside each entry of `data` in the Messages usage report, and do the days follow my local clock?**

Every entry in a Get Messages Usage Report response is a time bucket with three fields: `starting_at` (inclusive), `ending_at` (exclusive) and `results`, an array of usage items. Buckets snap to the start of the minute, hour or day in UTC, not to local time. Anthropic's example is a one-day bucket running from one UTC midnight to the next:

```json
"starting_at": "2025-08-01T00:00:00Z",
"ending_at": "2025-08-02T00:00:00Z"
```

An interval with no usage still appears, with an empty `results` list. This applies to `GET /v1/organizations/usage_report/messages`, part of the legacy Usage and Cost API on the Claude API; new integrations should call `GET /v1/organizations/analytics/usage` in the Usage and Cost Analytics API.